`GET /v1/organizations/apps/project_tag_keys` is the List Project Tag Keys endpoint, one of the Claude API's beta organization endpoints. A call to it returns the project tag keys that belong to the organization. The results are sorted by recency, so the newest tag key comes first and older keys follow.

```
GET /v1/organizations/apps/project_tag_keys
```